The `doe` mapping label in the `/claim-chart` skill of Anthropic's litigation-legal plugin stands for the doctrine of equivalents. It marks an accused feature as equivalent to a patent claim element under function-way-result or insubstantial differences, and it is used in infringement charts only. Two other labels have the opposite restriction: `anticipation` and `obviousness-combination` appear only in invalidity charts.